When each request carries everything needed to make sense of it, and can be understood without looking at any other request, the protocol is truly stateless. Simplicity, scalability and reliability are the three benefits credited to that property. This definition and these benefits open the case for changing the Model Context Protocol (MCP) in SEP-2575, "Make MCP Stateless", a proposal created on 2025-06-18 that has since reached Final status.